**I set up OpenTelemetry tracing first thing so it catches everything. Shouldn't the instrumentor import stay on line one after moving to `anthropic` Python SDK 1.x?**

Something else has to come ahead of it now. `HTTPXClientInstrumentor`, like Sentry's `httpx` integration, observes requests by patching `httpx`, and SDK 1.x makes its requests with the `httpx2` fork. For tracing or APM tools to see Claude API calls again, the application calls `httpx2.alias_httpx()` at the very top of its entry point, before the instrumentation library and before `httpx`:

```python
import httpx2

httpx2.alias_httpx()

# instrumentation imports and setup come after this point
```

From there on, `import httpx` yields `httpx2`. The order is enforced: the call raises `RuntimeError` if `httpx` or `httpcore` is already imported. It belongs in applications, never on a library's import path.